**New to this: if I launch three background sessions in the same repo, won't they overwrite each other's edits?**

By default in a git repository, no. A Claude Code background session dispatched from agent view (`claude agents`, research preview) or started with `claude --bg` begins in your working directory. Before editing files, Claude moves it into an isolated git worktree, a separate checkout under `.claude/worktrees/`. Parallel sessions can read the same checkout, but each writes to its own. From then on, Claude Code enforces worktree isolation for the session and any subagents it spawns.

There are exceptions. Isolation is skipped in some cases, such as an already open session you backgrounded with `←` or `/background`, or a non-git directory without a `WorktreeCreate` hook, and setting `worktree.bgIsolation` to `"none"` turns it off.